**Wanting working code to read before writing any**

Jun, a backend engineer at a weather-modelling startup, has read how a Model Context Protocol (MCP) server can answer a slow tool call with a handle to poll. He would like to see it running in real code before designing his own version.

The feature is the Tasks extension, `io.modelcontextprotocol/tasks`, and SEP-2663 (created 2026-04-27, Final) names mcpkit as its reference implementation. The repository is github.com/panyam/mcpkit. The implementation is in `core/task_v2.go`, and a usage example is in `examples/tasks-v2`. SEP-2663 links both at one specific commit:

```
https://github.com/panyam/mcpkit/blob/02cfbe0d2cada8167b9043b9130804c8638b0aa5/core/task_v2.go
https://github.com/panyam/mcpkit/tree/02cfbe0d2cada8167b9043b9130804c8638b0aa5/examples/tasks-v2
```

SEP-2663 preserves the design as accepted and does not reflect later protocol changes, so Jun should compare what he reads in mcpkit with the current MCP specification and its changelog.